`anthropics/anthropic` is the name of the Terraform provider that Anthropic offers for Claude Platform. It handles platform resources declaratively, as code; workspaces and agents are two examples of what it manages. The provider is one of four kinds of official Claude API tooling, next to the `ant` CLI, the client SDKs, and the libraries and integrations.